**Writing a test that asserts one span per operation**

*My integration test for a Claude Managed Agents session with async tools expects an OpenTelemetry span for each script and each call. Is that assertion sound before I merge it?*

It's too strict on both counts. OpenTelemetry spans are supported with async tools in the Claude Managed Agents beta (`managed-agents-2026-04-01`), but two things never get one. The first is a script itself, so an assertion that looks for a script span will fail. The second is any call that has no event. Remove the script check, and don't expect spans for calls without events. What you can test is the placement of a call that the API runs: its span is a child of the turn span in which the call runs.